**Q: What's on the checklist when claude-for-legal reviews a vendor's AI contract?**

The vendor-ai-review skill, part of the ai-governance-legal plugin in Anthropic's claude-for-legal GitHub repository, tells Claude to check 13 core AI-specific terms in every vendor AI agreement:

1. Training on our data
2. Confidentiality of inputs
3. Model changes
4. Output ownership / IP
5. Liability for outputs
6. Incident notification
7. Human review rights
8. Use restrictions
9. Audit / auditability
10. Subprocessors / model providers
11. Data residency
12. Term and termination
13. Stacked-vendor accountability

"Our" refers to the customer, because the skill always reviews from the side of the deployer or buyer. The last item asks whether the vendor provides the model itself or deploys or resells someone else's.